Support for `inference_geo` begins with the Claude 4.6 generation. The parameter, which picks the geography for model inference on a Claude Messages API request, is accepted by Claude 4.6 and later models, among them `claude-opus-4-6`, `claude-sonnet-4-6`, `claude-opus-5-6` and `claude-haiku-5-5`. Earlier models do not support it, and the API does not quietly skip the parameter for them: a request that includes `inference_geo` with such a model fails with a 400 error.